An aquarium's developer keeps a table that maps Slack channels to their Claude IDs. Weeks after she removed the jellyfish-exhibit channel, a keeper mentioned Claude there, got a reply, and reported that it knew nothing of the earlier planning. The table's stored ID still returned `404`.

Claude Tag is behaving as designed. A removed channel inherits whether Claude is on, such as from its Slack workspace. Where that inherited value is on, the next mention gets an answer and sets the channel up again. The fresh setup has a new ID, no settings of its own, and none of the deleted memory, which was what Claude had kept about the channel between sessions. Her table needs the new ID, and the old memory can't be restored, since removal can't be undone. The Claude Tag API is in beta, for Claude Enterprise organizations only.